A travel-planning agent recently stored its destination guide for five minutes. The next request resends that guide with newer material after it, marked to be kept for an hour. The developer's spreadsheet counts the guide as reused, yet the reported usage disagrees.

This is a rule of mixed-lifetime billing in Claude prompt caching. The Claude API charges cache read tokens up to position `A`, the token count at the last cache hit in the prompt. A hit on an entry cached with a 5-minute TTL (lifetime) does not count toward `A` when a 1-hour `cache_control` block after it is a cache miss. If no other hit counts, `A` is 0, and the tokens up to the last 1-hour block are charged as 1-hour cache writes. The spreadsheet needs to disregard such 5-minute hits and can be compared with `cache_read_input_tokens`.